**How a PreModelSwitch matcher is compared**

The matcher of a PreModelSwitch hook, available in Claude Code v2.1.251 or later, is tested against the canonical name of the model the session is switching to. Any `[1m]` suffix is ignored. An alias such as `opus`, a dated model ID, and a provider-specific ID such as an Amazon Bedrock model ID each match the single canonical name they resolve to. The matcher `claude-opus-5` therefore covers every spelling of Opus 5.